**Code review: a rule for Purview labels on Claude project uploads**

This Python rule runs over activities returned by the Compliance API endpoint `GET /v1/compliance/activities`. It inspects `purview_sensitivity_labels` on `claude_project_document_uploaded` records. That field reports the Microsoft Purview sensitivity labels of the file from which the document's text was extracted.

Submitted version:

```python
def label_status(activity):
    labels = activity.get("purview_sensitivity_labels")
    if labels and labels["type"] == "found":
        return "labeled"
    return "unlabeled"
```

**Comment 1.** A `type` of `found` doesn't mean that the file had a label. The rule has to look at the entries of `labels` as well. An empty `labels` under `found` is the one combination meaning that no label was found in the file.

**Comment 2.** The final `return` calls everything else "unlabeled". The field can be `Found`, `NotApplicable`, `Unreadable`, `NotChecked` or null. Null or absent means no answer was recorded, for instance because Anthropic had not enabled the field for the organization, or because the document was saved from text alone without its file. Absence also doesn't show that the field was off.

**Comment 3.** A `type` that the code doesn't recognize should count as an answer that is not known.

Revised version:

```python
def label_status(activity):
    labels = activity.get("purview_sensitivity_labels")
    if labels is None:
        return "no answer recorded"
    if labels["type"] == "found":
        return "labeled" if labels["labels"] else "no label found"
    return "not known"
```

**Comment 4.** The values are read from unsigned text inside the file, so they suit an alert and do not prove how the file is classified. If the organization has a customer-managed key, these values are not encrypted with it.